`addopts`, the pytest setting that holds default options, may already have a value when a project moves to `anthropic` Python SDK 1.x. The new option `-p tests._alias_httpx`, which loads a plugin that aliases `httpx` to the `httpx2` fork, is merged into that value and does not replace it. Projects configured through `pytest.ini`, `setup.cfg` or `tox.ini` handle it exactly as `pyproject.toml` does.

```toml
[tool.pytest.ini_options]
addopts = "<existing options> -p tests._alias_httpx"
pythonpath = ["."]
```